**Finding researchers, no-fee journals and publishing companies**

Which companies in a given country are publishing on a technology? Which open-access journals in a field charge no fees? Who at a university works on a certain topic? Lookups like these are examples of what research offices, libraries and funders want to know. One Claude marketplace listing claims that its connector answers such questions, and that listing belongs to OpenAlex, the free, open index of scholarly research.